**`thread.send()` threw an error. Is it safe to just send the same message again?**

Only sometimes, so check first. On a message thread (beta) in the Anthropic TypeScript SDK, compare the length of `thread.messages` before and after the failed `send()` or `stream()`. If it grew, the thread kept your message, and resending would repeat it, so retry with an empty `send()`. If it did not grow, make the same call again.

```ts
const before = thread.messages.length;
try {
  await thread.send(msg);
} catch (err) {
  if (thread.messages.length > before) await thread.send();
  else await thread.send(msg);
}
```

Per-call values, such as credentials passed on the failed call, need to be passed again on the retry.